A dynamic workflow in Claude Managed Agents (beta) is written by the agent, working from what its system prompt says. The prompt therefore influences how a run operates as well as when it starts. Lines worded for the agent's domain can add a review of each item, define what happens when an agent fails, pass along the date and time, or cap the run's duration. For example:

```text
One agent failing must not fail the run. List a contract whose agent failed as not covered.
Give the run a one-hour time limit.
```

Such lines are added when the job calls for them.